Allowlisting the source addresses of MCP webhook deliveries adds defence in depth, but HMAC signature verification is enough without it, which matters for gateways that cannot obtain stable ranges because of serverless hosting or dynamic NAT. Gateways that do allowlist need the server's egress ranges. Servers that publish no Server Card SHOULD document them out of band. Others MAY list them as CIDR strings on the card, at a location that depends on ext-server-card#55. In SEP-3415, the MCP Events extension (created 2026-10-05, status Final), the member is `egressIpRanges`, inside `remotes[].extensionsInfo["io.modelcontextprotocol/events"].webhooks`.